Omar typed the path to his plugin at the very end of a long test command, and the run didn't pick up the folder he meant. He is scoring a Claude Code plugin for invoice checks with `claude plugin eval`, available in v2.1.269 or later.

Argument order is the likely cause. The target, which says what to evaluate, belongs before `--tag`, `--allow-tools`, `--disallow-tools`, and `--json`. A target written after one of those options can be read as a tag, a tool name, or the JSON output path.

```bash
# Risky: the path can be read as a tool name
claude plugin eval --allow-tools Bash ./invoice-plugin

# Safe: target first
claude plugin eval ./invoice-plugin --allow-tools Bash
```